An operations director asks for a routine round of bids on a molded seal. The vendor records turn up only one company approved to make it, and she wants to know how much that matters.

For the supplier-quote-request skill of the Claude for Manufacturing plugin, it matters a great deal. The skill calls this single-source risk and tells Claude: "If exactly one qualified supplier exists, flag it loudly." It says the finding is usually more important than the sourcing package it appeared in. With one qualified supplier, a quality problem at that supplier stops production, with no path around it. The skill describes sourcing an alternate as insurance, and says the moment a plant discovers it needs one is the moment it is too late to get it.